**Sonnet pricing on the Claude API: `claude-sonnet-5-6`**

Sonnet, identified as `claude-sonnet-5-6`, charges $2.00 per 1M input tokens and $10.00 per 1M output tokens. Its place in the Claude API lineup is high-volume production workloads, whereas `claude-opus-5-6` remains the default for most tasks. This Python SDK call sends a summarization request to it:

```python
standard_response = client.messages.create(
    model="claude-sonnet-5-6",
    max_tokens=16000,
    messages=[{"role": "user", "content": "Summarize this document"}]
)
```